**Q: If our SSO breaks, what's the break-glass login for Claude for Government? I assume there's a local admin password somewhere.**

No such account exists: Claude for Government has neither a local break-glass account nor a stored password. The fallback is an emailed link. On the web portal's sign-in page, a Primary Owner or tenant administrator selects **Email me a sign-in link** and receives a single-use link that signs them in to the web portal without single sign-on. This works whether or not single sign-on is connected.

Domain conditions apply. Before the tenant has a verified domain, only tenant administrators can get the link. After that, request it with an address on one of the tenant's verified domains.